# Worked Example: An Expense Approval Card in Zoom Team Chat

The message card reference in the partner-built Zoom plugin, part of Anthropic's knowledge-work-plugins repository, includes a sample approval request for a Zoom Team Chat chatbot.

```javascript
{
  "content": {
    "head": {
      "text": "Expense Approval Required"
    },
    "body": [
      { "type": "message", "text": "John Doe submitted an expense report" },
      {
        "type": "fields",
        "items": [
          { "key": "Amount", "value": "$500.00" },
          { "key": "Category", "value": "Travel" },
          { "key": "Date", "value": "Feb 9, 2026" }
        ]
      },
      { "type": "divider" },
      {
        "type": "actions",
        "items": [
          { "text": "Approve", "value": "approve_500", "style": "Primary" },
          { "text": "Reject", "value": "reject_500", "style": "Danger" },
          { "text": "View Details", "value": "details_500", "style": "Default" }
        ]
      }
    ]
  }
}
```

Like every chatbot message, this card is wrapped in a `content` object holding a `body` array of typed components. The `head` is optional. It can include a `sub_head` object with its own `text` for a subtitle, but this card supplies only a title.

Four components make up the body. A `message` states who submitted the report. Next, `fields` lays out key-value pairs in columns, reading them from an `items` array whose entries each have a `key` and a `value`. The `divider` needs nothing beyond its `type` and draws a horizontal line between the details and the buttons.

Last comes `actions`, the component for clickable buttons that trigger webhooks. Each entry in its `items` array has a `text` label, a `value` and a `style`. Three styles exist, and this card uses all of them. Approve is `Primary`, a blue button. Reject is `Danger`, which is red. View Details is `Default`, which is gray.